The chat in Claude Design, Claude's tool for designs and prototypes, handles more than edit requests. A user can ask for options, as in "Show me 2–3 alternative layouts for this page." Claude can also be asked to explain its design decisions, to suggest improvements or to review the design for accessibility.